**INC-2101 and the N+1 query pattern**

INC-2101 is a fictional incident record in Anthropic's "Ship Your First Managed Agent" workshop, and it illustrates the N+1 query pattern, in which database queries multiply with the number of items handled. The record names commit 5d0c7aa as the root cause. That commit was a refactor that moved a batched `cart_items` query inside a per-cart loop. In the record's words, "One query per request became one query per item." The symptom, given in the record's title, was the cart's p99 latency, the 99th-percentile response time.